**Rolling back files after a TypeScript agent run ends (Claude Agent SDK)**

When the first query is done and you want its edits gone, resume the same session with a blank prompt, whose job is to open the connection, and trigger the restore from inside the message loop. The method that does the restoring is `rewindFiles()`, given the stored checkpoint UUID.

```typescript
const opts = {
  enableFileCheckpointing: true,
  permissionMode: "acceptEdits" as const,
  extraArgs: { "replay-user-messages": null }
};

const rewindQuery = query({ prompt: "", options: { ...opts, resume: sessionId } });

for await (const msg of rewindQuery) {
  await rewindQuery.rewindFiles(checkpointId);
  break;
}
```

Bash changes stay in place unless the main conversation had already edited those files with a tool such as Write or Edit.